# Tracing values: where each input comes from in EFS onboarding (Amazon Bedrock, Python SDK)

Onboarding an end customer to Enterprise Frontier Safeguards (EFS) on Amazon Bedrock mixes fixed strings with values copied from earlier responses. Tracing each to its origin shows which may be hard-coded.

**Fixed and used twice: `efs_edc_20261119`.** This policy name is the `policy` argument when listing eligibility lists and the key inside `policy_attestations` when creating the user profile, which identifies the customer to Anthropic.

**Fetched from Anthropic: the `elst_` ID.** Asking with `limit=1` returns the newest eligibility list.

```python
import os
import anthropic

client = anthropic.Anthropic()

page = client.beta.user_profiles.eligibility_lists.list(
    policy="efs_edc_20261119", limit=1
)
for version in page.data:
    print(version.id, version.file.size_bytes, version.file.sha256)
```

That ID later fills `eligibility_list_id` in the attestation.

**Established by you: whether the customer is listed.** Download the list to your systems and search it, as on Claude Platform. Your Anthropic account team supplies a script, and you ask them if the customer isn't there.

**Copied from AWS: the project ARN and application token.** Both go into the body of the beta link request, alongside the `uprof_` ID in the path. Pass the ARN unchanged, and use an Organization Admin's credential.

```python
profile_id = "uprof_011CZkZCu8hGbp5mYRQgUmz9"

link = client.post(
    f"/v1/user_profiles/{profile_id}/providers/aws/bedrock_workspaces",
    cast_to=object,
    body={
        "workspace_arn": "arn:aws:bedrock:us-east-1:123456789012:project/proj_abc123def456",
        "application_token": os.environ["APPLICATION_TOKEN"],
    },
    options={
        "headers": {"anthropic-beta": "user-profiles-bedrock-workspaces-2026-10-21"},
    },
)
```

**Returned at the end: a `bewo_` ID.** It marks a successful link between project and profile.